**Q: Surely client-side fallback is out of beta on Anthropic's own Claude API and only lagging on the clouds?**

No, the status is the same everywhere it's offered. Client-side fallback, the SDK middleware that resends a refused request to the next model on your list, is in beta on all seven supported platforms:

- Claude API
- Amazon Bedrock
- Amazon Bedrock (bedrock-runtime)
- Claude Platform on AWS
- Claude Models on Google Cloud (Anthropic managed)
- Claude Models on Google Cloud (Google managed)
- Microsoft Foundry

Going direct to the Claude API therefore doesn't get you a non-beta version. The middleware handles calls to the SDK's beta Messages methods.